**Q: I'd love to create my Anthropic SDK client with no arguments at all and let the environment handle federated auth. Which variables switch that on? Do I need the workspace one too?**

The direct environment-variable path for Workload Identity Federation (WIF), which trades your identity provider's JWT for an Anthropic token, activates only when three things are set together: the federation rule ID, the organization ID, and one identity token variable.

```bash
export ANTHROPIC_FEDERATION_RULE_ID="fdrl_..."
export ANTHROPIC_ORGANIZATION_ID="<your organization UUID>"
export ANTHROPIC_IDENTITY_TOKEN_FILE="/var/run/secrets/anthropic.com/token"
```

`ANTHROPIC_IDENTITY_TOKEN` can stand in for the file variable. The organization UUID appears on the Organization settings page in the Claude Console.

The SDK reads `ANTHROPIC_WORKSPACE_ID` as well, but its presence has no effect on activation. You still need it when the rule is enabled for all workspaces or for more than one.